**My Claude Managed Agents agent wrote its report to `brief.md` during the session. Is there a way to get that text into my Python script from the session's events?**

Yes. The session's event log records the agent's tool calls, and a call to the `write` tool carries the file path and content in its input. Iterate `client.beta.sessions.events.list`, match `agent.tool_use` events named `write` whose `file_path` ends with your file name, and read `ev.input["content"]`.

With the Python SDK, the `managed-agents-2026-04-01` beta header and `session` as your session object:

```python
import anthropic

client = anthropic.Anthropic()
BETAS = ["managed-agents-2026-04-01"]

brief = ""
for ev in client.beta.sessions.events.list(session.id, limit=1000, betas=BETAS):
    if (
        ev.type == "agent.tool_use"
        and ev.name == "write"
        and ev.input.get("file_path", "").endswith("brief.md")
    ):
        brief = ev.input["content"]
print(brief)
```

Don't break on the first match. The agent may have written the file more than once, so the loop keeps overwriting `brief` and ends with the last matching write.